**Q: We host on GitHub and want code scanning plus some proof of where our builds come from. Where do teams usually begin?**

For scanning, Anthropic's article "Preparing your security program for AI-accelerated offense" says static application security testing (SAST) tooling is widely available, both open-source and built into code hosting platforms. It runs as a continuous integration (CI) action with OWASP Top 10 and language-specific rule sets, and CodeQL on GitHub is the most common starting point. For build provenance, OpenSSF publishes a reusable workflow that produces SLSA Level 3 attestations from GitHub Actions. SLSA is a security framework with graded levels for builds, and Anthropic says adopting the workflow is significantly less work than the SLSA spec suggests.